Whether Claude is on under Claude Tag is a value that can be traced to one of six settings levels, named `default`, `slack_channel`, `slack_default`, `slack_grid_channel`, `slack_parent_channel` and `slack_workspace`. Each level has a matching nested attribute that Terraform can read but a configuration cannot set. In the Anthropic Terraform provider, these six make up `sources.enabled` on the `anthropic_beta_claude_tag_slack_workspace` resource.